**A conversation about which cases the analyzer should read**

Two engineers are preparing to hill-climb a Claude-powered app, meaning they will improve it round by round against a fixed eval. An analyzer will read transcripts each round and propose changes.

**Ines:** I sorted the baseline by score. The worst cases can go to the analyzer, and we keep the rest for scoring.

**Tom:** Two sets is the right default. Train is what the analyzer reads every round. Test is everything else: we score it each round next to train, the analyzer never opens it, and its score both picks the winning round and serves as our headline. Sorting by score is the part I'd drop.

**Ines:** Why? The failures are where the information is.

**Tom:** If train holds only low scorers, the analyzer sees nothing but pathological cases and tunes for the tail. Those cases also regress toward the mean when we re-run them, whether or not our change helped.

**Ines:** How would we notice?

**Tom:** Train would show a healthy gain while test stayed flat. That pairing is the signature of a train slice picked for low baseline scores.

**Ines:** A random draw might hold too few failures to learn from.

**Tom:** Then we enlarge train. It needs enough failures to show a pattern, from a handful up to a couple dozen, and size is the way to get them. Hand-picking is not.

**Ines:** And the passing cases that land in train?

**Tom:** They stay. The analyzer is still free to focus on the failures inside train. We draw at random, stratified by `tags[0]`, and the baseline score plays no part in the draw.